### Keeping a Claude Tag credential to part of a host

*One server of ours hosts several APIs. Can I stop a Claude Tag Bundle credential from being attached to every request that goes to that server?*

Yes, with `path_prefixes`. Two fields decide where a Bundle credential goes. `allowed_hosts` is a required list of strings naming the hosts that get the credential. `path_prefixes` is an optional list of strings naming the paths that get it. Setting only `allowed_hosts` won't narrow anything within a host, because `path_prefixes` defaults to every path. For your shared server, list the host in `allowed_hosts` and add the paths of the API you intend in `path_prefixes`. Both fields belong to the Claude Tag API, a beta available only to Claude Enterprise organizations.